**What Rust code can do with organization RBAC roles**

Role-based access control (RBAC) roles can be read through the roles resource of anthropic-sdk-rust, Anthropic's Rust SDK, but that resource cannot create, update or delete them. A `Page<BetaRbacRole>` comes from `GET /v1/organizations/rbac_roles` by way of `list(RbacRoleListParams)`. One `BetaRbacRole` comes from `GET /v1/organizations/rbac_roles/{rbac_role_id}` by way of `retrieve(RbacRoleRetrieveParams)`. These two read methods are the full set on the beta resource `client.beta().organization().rbac_roles()`.

```rust
// role_params is an RbacRoleRetrieveParams
// GET /v1/organizations/rbac_roles/{rbac_role_id}
let role = client.beta().organization().rbac_roles().retrieve(role_params).await;
```